**Q: What can go wrong when deleting a file via the Claude API? I want my error handling to cover the known cases.**

Four specific error codes are listed for Delete File (`DELETE /v1/files/{file_id}`, in the Claude API's beta reference):

- `claude_code_key_creator_not_member`
- `cmek_key_disabled`
- `cmek_key_network_blocked`
- `organization_on_hold`

Each of the four arrives with HTTP status 400, so the status alone won't tell them apart. The code itself appears in `error.details.error_code` in the response body.

That list is not the whole picture. Like any method of the Claude API, Delete File can also return the general HTTP errors, so include a fallback branch for failures that match none of these four codes.